Notebook cells scattered across a file are all that a moving company has of its ticket sorter: one cell builds the prompt, another calls Claude, and a third picks the reply apart. The help desk needs one thing to call. Anthropic's Python ticket routing example gathers these steps into `classify_support_request(ticket_contents)`, which uses Claude Haiku 5.5:

```python
import re
import anthropic

client = anthropic.Anthropic()
DEFAULT_MODEL = "claude-haiku-5-5"


def classify_support_request(ticket_contents):
    classification_prompt = f"""... <request>{ticket_contents}</request> ..."""
    message = client.messages.create(
        model=DEFAULT_MODEL,
        max_tokens=2048,
        output_config={"effort": "low"},
        messages=[{"role": "user", "content": classification_prompt}],
        stream=False,
    )
    if message.stop_reason == "refusal":
        raise RuntimeError("Claude declined to classify this ticket.")
    summary_and_intent = next(
        (block.text for block in message.content if block.type == "text"), ""
    )
    summary_match = re.search(
        r"<summary>(.*?)</summary>", summary_and_intent, re.DOTALL
    )
    summary = summary_match.group(1).strip() if summary_match else ""
    intent_match = re.search(r"<intent>(.*?)</intent>", summary_and_intent, re.DOTALL)
    intent = intent_match.group(1).strip() if intent_match else ""
    return summary, intent
```

The prompt, shortened here, asks for a one-sentence summary in `<summary>` tags and an intent, the ticket's category label, in `<intent>` tags. The function raises an error if Claude declines. Otherwise, two regular expressions extract the parts, and the caller receives the summary first and the intent second.